**Planning note: sizing the data-collection phase for Claude Fable 5.2**

A team lead scoping a move to Claude Fable 5.2 on the Claude API needs to know how much traffic to record. The model uses preserved thinking: a replayed `thinking` block stays valid only if the system prompt, tools and earlier messages match what its `signature` recorded. Finding the edits that break it starts from captured request bodies.

**Ticket 1: build capture, if it is missing.** An application that cannot yet record its request bodies has its first code change already defined. Everything later in the migration is measured through those bodies, so this ticket blocks the rest.

**Ticket 2: record ten to thirty normal conversations.** That range is enough. The recordings also do double duty: after consecutive requests are diffed, the same files serve as the test slice that is replayed to obtain the API's own diagnosis. No second collection round needs scheduling.

**Ticket 3: confirm coverage.** Where the product has these behaviors, the set needs one conversation for each:

| Product behavior | Conversation to include |
|---|---|
| Compaction or truncation | One that runs long enough to trigger it |
| Plugins or tools added live | One that connects a plugin or tool mid-session |
| Saved sessions | One resumed from storage or after a restart |

A product lacking one of these skips that row.

**Ticket 4: choose the machine.** The Python diagnostic scripts, `drop_block_probe.py` and `prefix_diff.py`, handle real user conversations, so reserve a machine that may hold that data.

**Not a ticket:** checking a regression suite made from these recordings into the repository. An eval set derived from captures is never committed, the same as the captures themselves.